**Worked example: Claude Code GitHub Actions on Google Cloud's Agent Platform with a custom GitHub App**

Priya's team has Claude access in a Google Cloud project and wants the Claude Code GitHub Action to use it. She has already created a Workload Identity Pool with a GitHub OIDC provider, a dedicated service account, and a custom GitHub App that pushes Claude's commits and posts its comments.

She adds four repository secrets. Two are for Google Cloud: `GCP_WORKLOAD_IDENTITY_PROVIDER` holds the provider's full resource name, and `GCP_SERVICE_ACCOUNT` holds the service account's email address. The other two belong to the app: `APP_ID` is its ID, and `APP_PRIVATE_KEY` is the contents of its `.pem` private key file.

After the checkout step, her job runs three steps:

```yaml
- name: Generate GitHub App token
  id: app-token
  uses: actions/create-github-app-token@v2
  with:
    app-id: ${{ secrets.APP_ID }}
    private-key: ${{ secrets.APP_PRIVATE_KEY }}

- name: Authenticate to Google Cloud
  id: auth
  uses: google-github-actions/auth@v2
  with:
    workload_identity_provider: ${{ secrets.GCP_WORKLOAD_IDENTITY_PROVIDER }}
    service_account: ${{ secrets.GCP_SERVICE_ACCOUNT }}

- uses: anthropics/claude-code-action@v1
  with:
    github_token: ${{ steps.app-token.outputs.token }}
    use_vertex: "true"
    claude_args: '--model claude-sonnet-5'
  env:
    ANTHROPIC_VERTEX_PROJECT_ID: ${{ steps.auth.outputs.project_id }}
    CLOUD_ML_REGION: us-east5
```

Both step IDs matter. `app-token` lets the Claude step read the app's token, and `auth` lets it read the project ID, so Priya never hardcodes her project. `CLOUD_ML_REGION` is the value to replace with the team's own region.

One change lies outside the workflow file. The `auth` step leaves a credentials file in the checkout, so Priya adds `gha-creds-*.json` to `.gitignore` on every branch that Claude commits to, which keeps the file out of commits.